DPoP, short for Demonstrating Proof of Possession, appears as a requirement on an Okta service application. Running Anthropic's example setup for Workload Identity Federation between Okta and the Claude API might involve turning that requirement off on the application. The change is tied to the example and may not be needed in every case. A production setup still has to meet the security requirements of the organization that runs it.